# A Top-to-Bottom Tour of the research-start Roadmap

The research-start skill, part of the legal-clinic plugin in Anthropic's claude-for-legal repository, gives Claude a fixed template for the research roadmap that a clinic student receives.

**Banner.** The first thing on the page reads "RESEARCH ROADMAP — LEADS, NOT AUTHORITIES". It warns that nothing below is a verified citation. The student verifies currency, applicability and accuracy, and the student finds the actual cases. Wrong or outdated items are expected, because the roadmap is "a map of where to look, not a substitute for looking."

**Body.** After the jurisdiction and practice area come these sections, in order:

- Seed documents to read first (the clinic's own materials, uploaded by the supervising attorney)
- Statutory starting points, marked UNVERIFIED and carrying VERIFY flags
- Case law areas to investigate, given as areas and not cases
- Administrative / regulatory sources, if applicable
- Secondary sources, for framework and not citation
- Search terms
- Uncertainty flags

**"What to do with this."** Five steps follow. The student gets the framework from a secondary source, then finds and reads the primary statutes and confirms that the citations are current. Next come the searches and the leading cases. Everything goes through a citator, which verifies that it is good law, before being relied on. With the rule in hand, the student returns and runs `/memo` to scaffold the analysis.

**Close.** Claude is told to end with the next-steps decision tree defined under `## Outputs` in the plugin's CLAUDE.md file, customized to what the skill just produced. Five default branches exist: draft the X, escalate, get more facts, watch and wait, and something else. They are a starting point and not a lock-in, and the lawyer picks.